**If a security posture control has status `failed`, can I be sure the setting itself is misconfigured?**

Not completely. In the Compliance API response from `GET /v1/compliance/organizations/{organization_id}/security_posture`, `failed` normally says that the control's current value falls short of the recommended value. There is a second possible cause, though: an attestation of a kind that this endpoint doesn't return can also put a control in the `failed` status.

That hidden attestation appears as `"attestation": null`, so null doesn't prove that nobody attested. For the same reason, a control can have a `failed` rating in the API while the Security posture page shows it as Passed. Compare `current_value` with `desired_state` before you conclude that the setting is wrong.